**Must I recreate a deployment to change its settings?**

*Whenever the config of one of our scheduled agents changes, my script archives the old deployment and makes a fresh one. It feels clumsy. Was that ever necessary in Claude Managed Agents?*

No. An existing scheduled deployment in Claude Managed Agents (beta) has its own update operation, UpdateDeployment. The path tells the two calls apart: with the deployment's ID it changes the configuration, and without an ID it creates a new scheduled deployment (CreateDeployment).

```
POST /v1/deployments/{deployment_id}   # UpdateDeployment
POST /v1/deployments                   # CreateDeployment
```

There is one exception. An archived deployment is immutable, so the ones your script has already archived can no longer be edited. Switch the script to the update call for deployments that are still active or paused.